A newsletter founder wants his news-digest agent to run by itself every Monday, and he plans to keep tweaking it in the months ahead.

The last step of Anthropic's launch-your-agent skill for Claude Code, "make it theirs", covers this. If the agent is scheduled, Claude creates a Claude Managed Agents deployment, which combines a cron schedule with initial events. The skill's rule is to use only relative dates in `initial_events`, so his kickoff text would say something like "the past week" and name no calendar date. Claude then does a manual `run` test of the deployment.

Eval results are recorded per agent version, and Next directions, the plan of later releases, is finalized. It includes a standing instruction that applies to his future tweaks: "re-run evals before promoting any new agent version to the deployment".